**Fourteen error variants for a paused deployment**

Fourteen named variants cover the failed run's error that the Anthropic Terraform provider can report for a paused Claude Managed Agents deployment. They are `workspace_archived_error`, `vault_not_found_error`, `vault_archived_error`, `unknown_error`, `skill_not_found_error`, `session_resource_not_found_error`, `self_hosted_resources_unsupported_error`, `organization_disabled_error`, `memory_store_archived_error`, `mcp_egress_blocked_error`, `file_not_found_error`, `environment_not_found_error`, `environment_archived_error` and `agent_archived_error`. Each one is a read-only nested attribute, and the parent of all 14 in the `anthropic_beta_deployment` data source is `paused_reason.error.error`.

```text
paused_reason.error.error.skill_not_found_error
```